Get Chat Project Usage and Get Project Usage are Claude Enterprise Analytics API endpoints that supply the names of claude.ai projects. They are needed because a Usage and Cost Analytics API report grouped by project (a beta feature for Claude Enterprise organizations with access to project tags) identifies each project by ID and gives no name. The ID's prefix selects the endpoint: `claude_proj_` IDs go with Get Chat Project Usage, and `chan_` IDs, which belong to the new projects experience, go with Get Project Usage. Both accept the Analytics API key that was used for the report.